A developer who wants a Haiku model and also wants to set `inference_geo`, the data residency control over where inference runs, has exactly one listed option: Claude Haiku 5.5. The Sonnet family offers four, namely Claude Sonnet 4.6, Sonnet 5, Sonnet 5.5 and Sonnet 5.6. These five models are available for data residency on the Claude API, on Claude Platform on AWS and on Claude Models on Google Cloud (Anthropic managed).